**Reading everything Anthropic did on a review case**

A compliance review case can record a refusal, an emailed warning or the suspension of the whole organization, and an action remains listed even if Anthropic lifts it. Two fields in the Claude API's beta List Review Cases response touch on this, and they differ in shape. The deprecated one, `enforcement_action`, is either null or one object, `{"type": "refusal"}`, so it misses warnings and bans. The field to use is the plural one, an array with a typed object per action: `enforcement_actions`.

```json
"enforcement_actions": [
  {"type": "refusal"}
]
```